**Agent Proxy won't start after a header redaction change**

If Claude Code's self-hosted Agent Proxy stops starting after you add headers to mask, look for a refused name. `Authorization` is one, and the proxy takes its value out of every check sent to Anthropic regardless. A name with `*` in it is another. Headers that frame the request or that Anthropic's check reads are refused too, for example `Origin`, `User-Agent`, `Content-Length`, `Content-Type`, and method or path overrides. Any of these in `SELF_HOSTED_AGENT_PROXY_REDACT_HEADERS` prevents startup.